Sam starts a long data migration with Claude Code and goes to make coffee, then walks back every five minutes to see whether it has finished.

The `PushNotification` tool lets Claude alert him instead. From a local session it sends a desktop notification. With Remote Control, or in a cloud session, it sends a push to his phone, which is what he needs when he is away from the desk. One exception matters for people on cloud providers: by default, the tool isn't available in local sessions on Amazon Bedrock, Claude Platform on AWS, Google Cloud's Agent Platform, or Microsoft Foundry. Sam is not on any of those, so he runs the session with Remote Control and asks Claude to notify him when the migration completes.